Marta's Go program asks Claude about the weather in Tokyo, using a weather tool. While it is running, her user types a follow-up: London as well, please. She wants that request to join the same conversation, without starting from scratch.

The tool runner in the Anthropic Go SDK, which manages the back-and-forth between Claude and her tools, gives her two ways to add a message. One is to append to the exported `Params` field directly:

```go
msg := anthropic.NewBetaUserMessage(
	anthropic.NewBetaTextBlock("Now check the weather in London too"),
)
runner.Params.Messages = append(runner.Params.Messages, msg)
```

The other is the convenience method `AppendMessages`:

```go
runner.AppendMessages(anthropic.NewBetaUserMessage(
	anthropic.NewBetaTextBlock("Now check the weather in London too"),
))
```

Marta needs only one of the two, since each adds the user message to the running conversation.